Jonas works on monitoring software for a factory floor. His server streams sensor readings and pushes alerts over a connection that stays open, and he needs a Claude Code plugin to link up with it.

Among the Model Context Protocol (MCP) server types in the plugin-dev mcp-integration skill, WebSocket provides real-time bidirectional communication. The skill's use cases for it are real-time data streaming, persistent connections, push notifications from the server and low-latency requirements, which describe what Jonas's server does.

The configuration takes `"type": "ws"`, a `url` and `headers`. The skill's example uses a `wss://` address and a bearer token:

```json
{
  "realtime-service": {
    "type": "ws",
    "url": "wss://mcp.example.com/ws",
    "headers": {
      "Authorization": "Bearer ${TOKEN}"
    }
  }
}
```

Jonas substitutes his own server's address and supplies the token through the `${TOKEN}` variable.